**Q: I'm new to the Zoom Windows Meeting SDK, and there are dozens of interfaces. Does each feature work differently, or is there a common recipe?**

There is one recipe. The singleton hierarchy guide in the Zoom plugin (a partner-built Claude plugin in anthropics/knowledge-work-plugins) says every feature follows the same 3-step pattern. First, navigate to the controller, a singleton object that you fetch from a service rather than construct. Second, register an event listener on it, which is the observer pattern. Third, call its methods. With audio, where `meetingService` is the SDK's `IMeetingService`, it looks like this:

```cpp
// Step 1: Navigate to the controller (singleton)
IMeetingAudioController* audioCtrl = meetingService->GetMeetingAudioController();

// Step 2: Register event listener (observer pattern)
audioCtrl->SetEvent(new MyAudioEventListener());

// Step 3: Call methods
audioCtrl->MuteAudio(userId, true);
```

Controllers return `nullptr` outside a meeting, so fetch them after joining.